The pilot went well, and now six department heads want to be next. Owen, who runs the rollout at an engineering consultancy, has been planning to take them in the order in which they emailed him.

When scaling Claude Cowork beyond a pilot, Anthropic advises administrators to prioritize teams on two criteria. First, the team's work regularly produces deliverables: reports, analyses, decks or formatted documents. Claude Cowork is built for delegation, in which a user describes a task and returns to finished work. Second, the team already works in tools that have available connectors in claude.ai. Connectors link apps and services so that Claude can retrieve data and take actions within them.

Owen asks each department what it produces and which tools it uses. The bids team, which writes proposals from material in Google Workspace, meets both criteria and moves to the front.